# How to Concatenate a Protocol with the clinical-trial-protocol Skill

The clinical-trial-protocol skill, part of the healthcare plugin in Anthropic's anthropics/healthcare repository, tells Claude to follow this procedure in Step 5 when building the final protocol file.

**Confirm the inputs.** Five files are required:

- `waypoints/intervention_metadata.json`
- `waypoints/02_protocol_metadata.json`, showing `step_4_status: "completed"`
- `waypoints/02_protocol_foundation.md`
- `waypoints/03_protocol_intervention.md`
- `waypoints/04_protocol_operations.md`

When `step_4_status` has any value other than "completed", or when one of the three markdown files is absent, the instruction is to display an error, ask the user to finish the earlier steps, and exit without concatenating.

**Join the files in order.** A single shell command does the assembly:

```bash
cat waypoints/02_protocol_foundation.md waypoints/03_protocol_intervention.md waypoints/04_protocol_operations.md > waypoints/protocol_complete.md
```

**Check the result from outside.** Confirm that `waypoints/protocol_complete.md` was created, then look at its size and line count to make sure all content went in. The skill's expected range is about 500KB-2MB and about 5,000-15,000 lines, covering all 12 sections.

**Check the result from inside.** Read the concatenated file and confirm four things: it is readable, all 12 section headers appear, nothing is missing or truncated, and the markdown formatting survived.

Updating the metadata files and displaying the completion summary come after these checks.